A data engineer at a subscription software company wants Claude to help colleagues query BigQuery. She has notes on four groups of datasets and is unsure how to lay them out on disk.

An Agent Skill organized by domain gives her a layout. `SKILL.md`, the Skill's main file, serves as overview and navigation, and a `reference/` directory holds one file per domain:

```text
bigquery-skill/
  SKILL.md
  reference/
    finance.md
    sales.md
    product.md
    marketing.md
```

Each dataset gets a one-line summary and a link in `SKILL.md`:

```markdown
# BigQuery Data Analysis

## Available datasets

**Finance**: Revenue, ARR, billing → See [reference/finance.md](reference/finance.md)
**Sales**: Opportunities, pipeline, accounts → See [reference/sales.md](reference/sales.md)
**Product**: API usage, features, adoption → See [reference/product.md](reference/product.md)
**Marketing**: Campaigns, attribution, email → See [reference/marketing.md](reference/marketing.md)
```

The summaries show Claude which file matches a question. A question about billing needs only `reference/finance.md`, so the other three files stay out of the context window and token usage remains low.